**Worked Example: Styling a Clean Tech Presentation with Arctic Frost**

Suppose a presenter is preparing slides about a clean tech project and wants to follow Arctic Frost, a theme from the theme-factory skill in Anthropic's anthropics/skills GitHub repository. The steps below apply the roles that the theme defines. The particular slide elements are illustrations chosen for this example.

1. **Check the fit.** Clean tech is one of the five uses for which theme-factory recommends Arctic Frost. The other four are healthcare presentations, technology solutions, winter sports and pharmaceutical content.

2. **Set the type.** Every slide title is a header, so it goes in DejaVu Sans Bold. The paragraphs and bullet points beneath the titles are body text, which Arctic Frost sets in DejaVu Sans.

3. **Choose the backgrounds.** The presenter gives the content slides a Crisp White (`#fafafa`) background, since the theme assigns that color to clean backgrounds. A box that calls attention to a key finding is filled with Ice Blue (`#d4e4f7`), the color for light backgrounds and highlights.

4. **Place the accents.** A band across the top of each slide uses Steel Blue (`#4a6fa5`), because it is the theme's primary accent color. Thin divider lines meant to look metallic use Silver (`#c0c0c0`), which Arctic Frost designates for metallic accent elements.

5. **Reuse white for lettering.** Crisp White has a second role in the theme as a text color, so the presenter uses `#fafafa` for the words placed on the Steel Blue band.